**The 2.1.288 thinking fix, removed in Claude Code 2.1.318**

The 2.1.288 fix in Claude Code kept the model's earlier thinking when a user resumed a conversation that had been started on version 2.1.286 or earlier. Claude Code 2.1.318, released November 4, 2026, removed that fix. As a result, the earlier thinking in those older conversations can be dropped on resume.